**Q: Was about to write a cron job that renews my users' OAuth tokens for an MCP server. Necessary with Claude Managed Agents?**

Not if you use an `mcp_oauth` vault credential (beta, header `managed-agents-2026-04-01`) with a `refresh` block. That type is for MCP servers using OAuth 2.0, and when `refresh` is supplied, Anthropic refreshes the access token for you once it expires. In Python, with `client` as the SDK client and `vault` as the user's vault:

```python
credential = client.beta.vaults.credentials.create(
    vault_id=vault.id,
    display_name="Alice's Slack",
    auth={
        "type": "mcp_oauth",
        "mcp_server_url": "https://mcp.slack.com/mcp",
        "access_token": "xoxp-...",
        "expires_at": "2099-12-31T23:59:59Z",
        "refresh": {
            "token_endpoint": "https://slack.com/api/oauth.v2.user.access",
            "client_id": "1234567890.0987654321",
            "scope": "channels:read chat:write",
            "refresh_token": "xoxe-1-...",
            "token_endpoint_auth": {
                "type": "client_secret_post",
                "client_secret": "abc123...",
            },
        },
    },
)
```

Check `refresh.token_endpoint` carefully, because it can't be changed afterward.